A new hire at a translation service for restaurant menus was asked to connect the company's Azure subscription to Anthropic. He needed cooperation from the person who controls cloud permissions and wanted to know at which point to involve her.

Linking a cloud account in the Verification Portal, for an AWS account, a Google Cloud project, or an Azure subscription, runs in three stages in a fixed order:

1. **Identify the account.** Tell the portal which cloud account to link.
2. **Grant verification access.** Run the setup that the portal shows for that cloud.
3. **Verify.** The portal checks that the access is in place.

His colleague's part belongs in the middle stage, after the subscription is identified and before verification. One detail matters for handoffs: until verification succeeds, the attempt is stored only in his browser, so other admins see the subscription as not linked.